No checklist catches everything that can be wrong with the cases in a Claude API eval. Some problems surface only when a person looks at the raw items. For that reason, whoever audits the case set should recommend that the eval's owner also read a handful personally. This direct human read adds a second pair of eyes to the audit's sampled close read.